Claude Data offers two ways to change a dashboard or other work after Claude builds it. The user can ask Claude in the chat, with requests like "Add a filter for region" or "Change this to a weekly view." The user can also click a title, caption, or chart and change it directly, without asking Claude. Direct edits appear in version history. People with view-only access can't edit a dashboard.